A channel rule applies a Claude Tag Bundle in many channels at once, and Claude Tag read-only mode doesn't cover it. The mode makes claude.ai and Slack refuse certain manual changes while it is on, but a person who sets a channel rule can still give Claude a Bundle's access in a channel. This matters to users of the Claude Tag API, a beta available to Claude Enterprise organizations only.